**`id`, `name` and `role_ids`: what to note when listing groups**

These three fields are recorded for every group in the first step of a Claude Enterprise group membership audit with the Admin API. List the organization's groups, a read covered by the `read:rbac_groups` scope, and keep the values. `role_ids` shows which roles a group carries, so the groups with sensitive roles can be set aside for review. The `id` then identifies each chosen group when you fetch its members.